# Reading a diff from Claude Sonnet 5.5: where the extra lines come from

A maintainer asks a coding agent built on Claude Sonnet 5.5 to fix a date-parsing bug and receives more than the fix. The surplus has two possible origins, and each has its own remedy.

**Supporting material.** Claude Sonnet 5.5 tends to add tests, documentation and small helper files in the style of the repository without being asked. This occurs at every level of effort (the setting that mainly controls how much the model thinks), and more at higher levels. The fix itself stays near what was requested, and most teams are glad of the additions. A maintainer who wants only the explicit request adds this paragraph to the system prompt:

```text
When the work the user asked for is done and checked, stop and report. Don't add features, tests, files, docs, or refactors that weren't asked for. If you think one would help, mention it at the end instead of doing it.
```

At `xhigh` and `max`, it reduces the additions and shrinks changes overall.

**After-the-fact review.** At `xhigh` and `max`, Claude Sonnet 5.5 may finish the task and then begin review and verification rounds of its own, sometimes through subagents if the harness offers them, fixing related problems it noticed. That spends time and tokens. It is rare at `high` or below, where routine fixes belong. To stay at a top level and aim the thoroughness at the task, use:

```text
When the work the user asked for is done and its checks pass, stop and report. Don't start extra rounds of review or hardening on your own, and don't launch reviewer subagents unless the user asked for a review. If you think a deeper review is worth doing, say so at the end.
```

In coding tests at `max` effort, this ended reviewer subagent launches and lowered session cost by about a third with quality unchanged. The main agent still started some review rounds, only fewer.